Chen, a protocol writer whose experience is all in small-molecule pills, has been assigned to a protein therapy and does not know where to look for comparable products. Anthropic's clinical-trial-protocol skill in the anthropics/healthcare GitHub repository sends any biologic to its BLA (Biologics License Application) research track, Step 2B.3d.

This track uses different references from the drug tracks. Claude is instructed to query the Purple Book, the FDA's listing of biologics and biosimilars, and CBER guidance for the biologic class. From approved biologics it extracts similar products in the therapeutic class, the immunogenicity assessment approaches they used, and manufacturing/CMC complexity considerations (CMC covers manufacturing, stability and quality). If a reference product exists, it also extracts biosimilar development pathways. The skill's output is a preliminary protocol that requires professional consultation.